`claude-office-snipped-results` is a Claude for M365 IndexedDB database scoped to the device profile rather than the individual user. Current versions of the add-in put no conversation content in it and store only the time of the last sign-out or account switch. They keep the parts of a conversation that were moved out of Claude's working context in memory and, for a saved conversation, with that conversation. Earlier versions also kept those parts in this database, and such parts can include document content.